**I've been looking at the IONOS Cloud MCP plugin in the Claude marketplace, and I assumed its connector is hosted remotely somewhere, so nothing actually runs on my machine. Have I got that right?**

No, it works the other way around. The IONOS Cloud MCP plugin includes a connector named IONOS Cloud, and the marketplace listing marks that connector "Runs on your computer." So the connector runs locally, on the machine of the person using it. It appears under the listing's "What's included" heading, labeled as a Connector. The plugin as a whole is described as a way to inspect and manage IONOS CLOUD infrastructure via MCP, and the IONOS Cloud connector is the component it ships with.